**`list-inference-profiles` and `list_foundation_models` side by side**

`aws bedrock list-inference-profiles` and Boto3's `list_foundation_models` both help you find Claude IDs on Amazon Bedrock, with different results. The AWS CLI command prints the inference profile IDs callable from the region you name:

```bash
aws bedrock list-inference-profiles --region us-west-2
```

The Boto3 (Python) call `list_foundation_models(byProvider="anthropic")` returns base model IDs for all Claude models available through Bedrock. An inference profile ID is a prefix, a period and a base ID, so `anthropic.claude-opus-5-5` becomes `global.anthropic.claude-opus-5-5`.